Port 8000 should not be opened directly to the internet, because the server listening on it does not authenticate anyone by default. A gateway or proxy must stand in front of it, authenticating callers and forwarding only those session identifiers (session_ids) that belong to the authenticated caller. This security warning comes from the README for the research-agent hosting server in `claude_agent_sdk/hosting/` of Anthropic's claude-cookbooks repository.